A developer at a real-estate listings company experiments on her laptop with Claude-written property descriptions. Later the same code will run as an unattended service. She wonders whether the credential should act as her or as something that isn't a person, and where that choice is made.

It is made in the **Linked account** setting when creating a Developer API key, the secret that lets code call the Claude API, in the Claude Console. The setting says who the key acts as and so determines the key's type:

- Your own name, marked **(you)**, creates a personal key.
- A service account creates a service account key. Only organization admins can pick one.
- **Not linked** creates a legacy workspace key, which shouldn't be used for new integrations.

To have a key act as her, she selects her name. To have one act as a service account, an organization admin makes the selection.